When a company has a Business Associate Agreement together with Legacy Zero Data Retention, protected health information (PHI) might already sit in its current Claude Platform organization. While preparing for the Enterprise Frontier Safeguards beta, it avoids three actions: linking that organization from another one, answering **No** to its PHI question, and asking for the record that marks it as not processing PHI. Avoiding them keeps the no-PHI record off the current organization.